Times New Roman at 11pt for data cells and 12pt for headers is the fallback type setting for a comps sheet, meaning a spreadsheet that compares a group of peer companies. Three kinds of text are bolded under the same fallback: section headers, company names and the labels of statistics such as Maximum or Median. If the user states a preference or uploads a template, Claude is to follow that instead. The skill that suggests this typography is comps-analysis, published by Anthropic in the anthropics/financial-services repository.